Priya copied a colleague's shell profile and wanted to undo one of its Claude Code switches. She changed the value from `1` to `0`, relaunched `claude`, and found that the switch was still in effect.

The variable she edited was `DISABLE_ERROR_REPORTING`, one of the Claude Code variables that check only whether they are set. `CLAUDE_CODE_DISABLE_NONESSENTIAL_TRAFFIC`, `DISABLE_TELEMETRY`, and `CLAUDE_CODE_TMUX_TRUECOLOR` work the same way. Any non-empty value, including `0`, turns their behavior on.

To turn the behavior off, Priya either unsets the variable or sets it to an empty value. In a shell, she does it before launching:

```bash
unset DISABLE_ERROR_REPORTING
claude
```

A settings file can set a variable but can't remove one, so there the empty value is the option:

```json
{
  "env": {
    "DISABLE_ERROR_REPORTING": ""
  }
}
```